If your organization has a customer-managed encryption key (CMEK) entry in Claude that it wants to clear out, confirm first that not a single workspace uses the key. Archiving a workspace doesn't help, because an archived workspace that uses the key still prevents the removal. When the key is free of workspaces, the Claude Console action to choose is **Delete encryption key**. The removal of Claude's record is permanent.